Short on time before his Family Law final, Raj wants to drop a unit that barely shows up on old exams. He also recalls that the professor spent several lectures this term on a new case.

The exam-forecast skill of the law-student plugin, in Anthropic's claude-for-legal repository, warns against the first idea. It says the forecast does not replace studying everything on the syllabus: "Forecast is weighting, not elimination. Skipping a topic because it's historically under-represented is how students get burned." Raj can give the unit less time, but he should still cover it.

The new case raises a separate limit. If a professor has shifted focus this year, such as by emphasizing a new case in class lectures, the skill doesn't see that unless the student tells it. Raj needs to mention those lectures when he asks for the forecast.